Task budgets pass through untouched when the Claude SDK tool runner sends its on-demand compaction request (beta `compact-2026-09-04`, the feature that returns a summary in place of a reply). The runner removes some other parameters from that request, but it doesn't edit the budget. As a result, one setting inside the budget makes the request fail with a 400 if it has a value. Leave it empty: `output_config.task_budget.remaining`, or `OutputConfig.TaskBudget.Remaining` in C# and Go, or `outputConfig.taskBudget.remaining` in Java and PHP.